# Troubleshooting Task Polling in the MCP Tasks Extension

These entries apply to clients and servers that implement SEP-2663, the MCP Tasks Extension proposal (created 2026-04-27, Final; it records the accepted design, and the current specification is authoritative). In this design a server may answer `tools/call` with a `CreateTaskResult`, a handle to asynchronous work that the client polls with `tasks/get`.

**The first `tasks/get` does not find a task that was just created.** This points to the server. It MUST NOT return `CreateTaskResult` until a `tasks/get` for that `taskId` would resolve, and on eventually-consistent infrastructure it MUST wait for consistency before it responds. Clients are not expected to poll speculatively for creation.

**Polling requests are being rate-limited.** Servers MAY throttle a client that polls faster than the recorded `pollIntervalMs`. Clients SHOULD follow that value, and since it MAY change during the task's lifetime, an interval cached at creation can become outdated.

**Work is lost after a client crash.** The `taskId` was probably held only in memory. Clients SHOULD write task IDs to durable storage so that polling can pick up again after a crash or restart. The same ID is used for `tasks/get`, `tasks/update` and `tasks/cancel`.

**The client mishandles a brand-new task.** The task in `CreateTaskResult` is the seed state. Its status is usually `working`, but other values are possible, so code that hard-codes `working` can take the wrong branch.

**The client never sees the result.** A fixed number of polls may end too soon. Polling SHOULD continue until the task reaches a terminal status, such as `completed`, or until the client invokes `tasks/cancel`.